Under zero data retention (ZDR), the pauses of Resumable Messages don't add retention. Resumable Messages are a Messages API beta on select Claude models in which a long response can stop, return a resumption token, and continue in a later request. The reason a pause adds nothing is that the client holds the token. Any data retention requirements of the model itself continue to apply.